**Tools that programmatic tool calling excludes (Claude API)**

Programmatic tool calling is the Claude API feature in which Claude writes code that calls tools from inside a code execution container, using tool version `code_execution_20260120` or later. Two groups of tools are excluded from it. The first is any tool provided by an MCP connector. The second is the computer use and browser use toolsets, `computer_toolset_20260801` and `browser_toolset_20260801`. For those two toolsets, the `allowed_callers` field, which lists who may invoke a tool, accepts only the value `"direct"`, so code running in the container cannot be a caller.